Role-based organization arranges a Claude Code plugin's agents by their primary role. According to the plugin-structure skill's `component-patterns.md` reference, it fits when agents have distinct, non-overlapping roles, when their responsibilities are clear, and when users invoke the agents manually. The example has agents that review code, generate tests, write docs and refactor code:

```
agents/code-reviewer.md
agents/test-generator.md
agents/documentation-writer.md
agents/refactorer.md
```